# Self-check: true or false about linked cloud accounts

Each statement concerns linking an AWS account, Google Cloud project or Azure subscription in Anthropic's Verification Portal for Claude Platform.

**1. “Admin access needed” always means that you lack the right role.**
False. You might be signed in to the wrong organization, and the fix then is to open the portal in the one that you want to link from. If the organization is right and your role can link accounts, click **Try again**. Without such a role, ask someone who holds it to link the account.

**2. With “You have view-only access here”, switching organizations is a safe way to get the Link account button.**
False. The link can't be moved by you afterward. Ask an admin of all the organizations that are linked to yours in the portal, or contact Anthropic support.

**3. A fellow admin can see your half-finished attempt.**
False. Before verification succeeds, only your browser has the attempt, and other admins see an unlinked account. You resume with **Continue verification** when the status is **Waiting for verification**, or with **Retry verification** when it is **Verification failed**.

**4. “Account limit reached” refers to the cloud that you selected.**
True. The organization has the maximum number of accounts that it can link on that cloud. To link more, contact the account team or Anthropic support.

**5. A refresh that says “Couldn’t verify access” unlinks the account.**
False. The account remains linked while you grant the access again. The access might have been removed, might never have been set up, or might be set up in a way that the portal has stopped accepting.